**Q: How did the Shortcut team measure whether a model was any good at Excel work, and how did models do early on?**

Fundamental Research Labs, the maker of the AI spreadsheet tool Shortcut, built a benchmarking infrastructure to measure AI performance on spreadsheet tasks. It consists of realistic, difficult Excel problems that have verifiably correct answers. Early results were low: when Shortcut first launched, the best models the company tested scored in the 4-to-5.5 range out of 10. Nico Christie, who leads Shortcut, reported that tasks failed roughly 70% of the time with other model providers, meaning providers other than Anthropic. These figures come from Anthropic's case study of Fundamental Research Labs.